A custom tool in Claude Managed Agents (beta) is a tool that the developer defines, as opposed to one from the built-in toolset. Its definition is an object in the `tools` array passed to `client.beta.agents.create()` in the TypeScript SDK. The definition shown here has five fields: `type: "custom"`, a `name`, a `description`, an `input_schema` written in JSON Schema, and a `permission_policy`. This `run_tests` tool requires one string input, `test_path`.

```typescript
const agent = await client.beta.agents.create({
  name: "Code Reviewer",
  model: "claude-opus-5-6",
  tools: [
    {
      type: "custom",
      name: "run_tests",
      description: "Run the test suite",
      input_schema: {
        type: "object",
        properties: {
          test_path: { type: "string", description: "Path to test file" },
        },
        required: ["test_path"],
      },
      permission_policy: { type: "auto" },
    },
  ],
});
```